**Pairing session: preparing a limit request for a second Claude Platform on AWS organization**

**Ines:** I'm in the Claude Console for our analytics organization, but the one that needs higher rate limits is production. Where do I switch?

**Dele:** You can't, on Claude Platform on AWS. Sign out, then come back in through the AWS Console using the IAM role for production's AWS account.

**Ines:** Done, with the Admin role. The **Rate limits** page offers **Contact sales** and nothing else. No error.

**Dele:** That's what happens when the principal lacks `aws-external-anthropic:ListAccountRateLimitIncreaseRequests`. The button goes through the AWS gateway, so IAM decides whether you see it. Check `aws-external-anthropic:CreateAccountRateLimitIncreaseRequest` as well, or the form will fail when you send it.

**Ines:** The role allows `List*` and `Create*` on our workspace ARNs.

**Dele:** That doesn't cover them. Both are account-scoped and need `"Resource": "*"`. `AnthropicFullAccess` grants the pair. For any other policy, even an AWS managed one, read the document.

**Ines:** Fixed, and **Request higher limits** is showing. I have daily token totals ready.

**Dele:** It wants peak input and output tokens per minute, and whatever you enter applies to every model you select. Estimates are fine. Drop cache reads from **Input**, since most models don't count them against input-token limits.

**Ines:** And the higher spend cap we want?

**Dele:** Put that in the field describing what you're building and why, along with any per-model differences. Then add expected monthly spend in whole US dollars and a single contact email.